When someone wants Claude to know how to handle a specific task or workflow, they can write down instructions for it and package them as a simple folder. That folder of instructions is what Anthropic calls a skill. The definition appears at the opening of "The Complete Guide to Building Skills for Claude", a guide that Anthropic published on claude.com.